An operations engineer's alert fires because an employee's temporarily increased Claude cap has an end date of yesterday but still shows the higher amount. Nothing is broken. In List Effective Spend Limits (`GET /v1/organizations/spend_limits/effective`), a beta Claude API endpoint that works for Claude Enterprise organizations and not for Claude Console ones, the `auto_raise` object describes an automatic raise of a member's per-user limit. Its `expires_at` is an RFC 3339 datetime marking when the raise expires, which is the start of the limit's next period. The limit does not drop at that instant: it holds the raised amount until Anthropic reverts it some time later. An `expires_at` in the past is therefore normal, and the alert should read the row's `amount` for the cap currently in effect.